**Incident review: failures while closing an Anthropic Java SDK client**

*What the service did.* A Java 21 application summarized support tickets with asynchronous Claude API calls and saved each result to a database inside a callback. Because those callbacks block, the team had correctly replaced the default completion executor (the executor that starts async requests, processes responses and runs chained callbacks) using the `completionExecutor` builder method from the latest version of the Java SDK:

```java
ExecutorService appPool = Executors.newVirtualThreadPerTaskExecutor();

AnthropicClientAsync client = AnthropicOkHttpClientAsync.builder()
    .fromEnv()
    .completionExecutor(appPool)
    .build();
```

A report generator elsewhere in the application also submitted tasks to `appPool`.

*What went wrong.* At the end of a batch, the code closed the client. Some unfinished calls failed with `RejectedExecutionException`, and the report generator found its executor shut down.

*First cause: closing too early.* Async calls must be allowed to finish before the client closes. Otherwise a call can fail with exactly that exception.

*Second cause: a shared executor.* When the executor given to `completionExecutor` is an `ExecutorService`, closing the client shuts it down. Such an executor must not be shared with other clients or with the rest of the application.

*Changes made.*
1. The client received an executor that nothing else uses, and the report generator received its own.
2. The batch now collects its futures and waits for all of them before closing the client.
3. A sibling service on a Java version before 21, where virtual threads are unavailable, uses a dedicated `Executors.newCachedThreadPool()` under the same rules.